**Q: `detect-breaking-changes` went green on my anthropic-sdk-typescript pull request, so I figure there's nothing to flag about compatibility. Correct?**

No. The repository's CLAUDE.md warns that where CI runs `detect-breaking-changes`, the job misses most breaks in hand-written API, and it misses all changed defaults and newly rejected inputs. Contributors have to call those out themselves, so a PR that changes a default or starts rejecting an input says so whatever the job reports. The file also explains how to read one kind of failure. If your PR targets a branch other than the one for the next release, and `detect-breaking-changes` fails the same way there, the break comes from that branch.